An infrastructure team runs a deployment assistant whose scripts read logs, run tests and restart services. They want a person to confirm every restart, and they wonder whether calls buried inside a script slip past their rules.

They don't. In Claude Managed Agents (beta, header `managed-agents-2026-04-01`), async tools let the agent call its tools from scripts, and permission policies apply to each call that a script makes. Permission policies are the rules that determine whether a call needs confirmation. A restart call that needs confirmation doesn't start until the team allows it.

The wait is narrow, though. Only the code that needs the restart's result has to wait for the answer. Code that doesn't depend on that result, such as the log reading, can carry on in the meantime.